`legal_name` and `domains` are the two columns, below a header row, in the CSV file of Anthropic's zero data retention (ZDR) eligibility list. When a company has several domains, semicolons separate them, and some companies have no domain listed. A business on Claude Platform compares its customers ("end customers") with these columns on its own systems. It can use its own tools or the matching script that its Anthropic account team provides. The check doesn't involve sending end-customer names to Anthropic.